To stop interactive Claude Code use from billing Claude Console after developers have moved to Claude Enterprise, an admin needs their Console login tokens revoked and their Claude Code workspace keys disabled. Removing the migrated members from the Console org does both, and rotating their keys is the other cleanup option. Timing matters, because the step has no automated rollback: confirm first that each person's Enterprise access works. One gap remains afterward. API keys those members made in other Console workspaces survive the removal and need to be reviewed and disabled on their own.